**Rewind code to here** is the checkpoint option in the Claude Code VS Code extension that undoes Claude's file edits. To use it, go to the chat panel, hover over the message you sent before those edits, click that message's curved arrow button, and select **Rewind code to here**. Rewinding has limits: there are things it can't undo and things it can overwrite.